Oluwaseun, a database administrator, reviews every query pattern before a new service may use the company's Postgres cluster. A team wants to store its agent's conversations there using `PostgresSessionStore`, the `pg`-backed reference adapter for the Claude Agent SDK for TypeScript, and he asks what statements it will send.

Two operations carry the transcript. The write method, `append()`, is a single multi-row `INSERT` into the table `claude_session_entries`, which holds one row per transcript entry. The read method, `load()`, is `SELECT entry ... ORDER BY id`, where `id` is a `BIGSERIAL` that orders entries within a `(project_key, session_id, subpath)` key.

Cleanup is the team's responsibility, because the SDK never deletes from a store unless `deleteSession()` is called with `delete()` implemented. Since the adapter is reference code that isn't maintained for production, Oluwaseun asks for a load test at the expected throughput.